**Approving a whole MCP server or just one of its tools**

An agent might need every tool from a GitHub server, a single query tool from a database server, and nothing from Slack except sending messages. The Claude Agent SDK expresses this mix in one list of MCP (Model Context Protocol) tool names, where `*` stands for all tools of a server and an exact name approves only that tool. The list is `allowed_tools` in Python and `allowedTools` in TypeScript.

```python
options = ClaudeAgentOptions(
    mcp_servers={
        # your servers
    },
    allowed_tools=[
        "mcp__github__*",
        "mcp__db__query",
        "mcp__slack__send_message",
    ],
)
```